**Q: We're on a Team plan and want text answers from a connector without the embedded apps. Do we have to remove the connector entirely?**

No. On Team and Enterprise plans, an owner can go to Organization settings > Connectors in Claude and disable the specific tool calls that render interactive connectors. The connector itself stays on, and its text-based tools continue to work normally. If you are a Team or Enterprise user and not an owner, ask your organization owner to make that change.

Individual users have a different route. They can disable specific connector tools through the "Search and tools" menu in their conversation.